**Q: TTFT counts tool calls as output, so for my Claude voice agent I stop the timer at the first tool call. Correct?**

Not for voice. The general definition of time to first output (TTFT) does end at the first text or tool call after any thinking, but a voice turn is usually judged by the first text alone, because a tool call isn't speech. Suppose a caller asks about an order and Claude's turn begins with a lookup tool call. There is nothing to say aloud at that moment, so stopping the timer there makes the turn look faster than it sounded. Keep the clock running until the first text arrives from the Claude API.